How long will each model keep working? A small game studio faces that question because its dialogue generator, bug triage bot and translation script each call a different Claude model. One developer tracks end dates by hand from remarks in team chat.

The Claude Platform "Model deprecations" page gives him a better reference. Found at https://platform.claude.com/docs/en/about-claude/model-deprecations, it lists lifecycle status and retirement commitments for every Claude model, so he can check all three tools in one place.

Take the dialogue generator, which runs on Claude Fable 5.1. That model's status is Active (legacy): it is still available, and Claude Fable 5.2 is the current Fable model. Claude Fable 5.1 was released on September 1, 2026, and will retire not sooner than September 1, 2027. Anthropic suggests considering a migration to Claude Fable 5.2.